**Q: Am I right that claude-for-manufacturing keeps only what it read off my floor plan, and not the drawing file itself?**

Yes. Anthropic's claude-for-manufacturing plugin never stores the floor plan drawing, only what was read from it, such as zones, machine labels and positions. That floor layout is kept inside the plant profile, with one section per site. It travels with the profile on the plant setup page, which every skill in the plugin brings in with:

```
plant_setup.py find
```

Because the layout rides along with the profile, later runs of `daily-production-report` can draw the floor view without the drawing being uploaded again.